Prompts written for Claude Sonnet 5 are a sound baseline for Claude Sonnet 5.5. They should perform well on the newer model with no edits, and the prompting patterns developed for Claude Sonnet 5 are still a reasonable place to begin. Model choice has one notable exception: when the job is among the hardest long-horizon work, an Opus model is a better pick than Claude Sonnet 5.5.